**Two waits, two different bills**

Waiting on a server-run call or a script costs runtime; waiting on your answer costs none, provided nothing else is running and the session has gone idle. That is the split in a Claude Managed Agents session with async tools. A stopped agent is no guarantee of savings: scripts still open after a refusal or error add runtime as they work, and possibly while paused over a lot of unread output, until something such as a `user.interrupt` ends them. The deciding factor in each case is whether the session is `running`.